**I'm new to this, so bear with me. A labmate told me the LatchBio plugin only lets Claude look at our data, and that starting a workflow isn't part of it. Is she right?**

She's mistaken about that limit. Browsing data is one of three things that the LatchBio listing in the Claude marketplace says its Latch MCP allows. The Latch MCP is the connection between Latch and Claude, and with it you can browse data, start bioinformatics workflows and monitor workflow executions, meaning the runs of those workflows. Its tool list reflects all three activities: it includes `list_files` and `get_file`, `launch_workflow`, and `list_executions` and `get_execution`. Starting a workflow and following its execution afterward are both things you can do from Claude.